**Q: A teammate mentioned "client-side fallback" for Claude and I nodded along. What is it, in plain terms?**

It's a beta feature of the Claude SDKs for requests that a model refuses. You give the SDK a list of backup models, and when a request is declined, the SDK tries it again on the next model in that list. The retry happens inside the SDK, in middleware, which means code that runs around each request the client makes. You configure it a single time, when you create the client, instead of at every call site. The result is that your users receive an answer while your own application contains no retry logic. It works with the beta Messages methods of the Messages API.